Priya maintains her company's infrastructure as code and has been asked a simple question by the operations lead: which Slack channels and workspaces is this particular Bundle hooked up to? She would rather get the answer inside her Terraform configuration than look it up by hand.

The Anthropic Terraform provider, installed from the source address `anthropics/anthropic`, has a data source for this: `anthropic_beta_claude_tag_bundle_targets`. Given a Bundle, it returns that Bundle's Bundle Targets. Each Bundle Target records one Slack channel or one Slack workspace that the Bundle is attached to. Priya supplies the Bundle's identifier as `bundle_id` and reads the results from `items`.

She notes one caveat for her team. The provider is in public beta, and Anthropic warns that continued development may bring breaking changes that require updates to a configuration.